Gamma is a product listed on the Claude Marketplace, where it is categorized as a visual communication platform and marked "Powered by Claude." According to that listing, Gamma takes either an idea or content that already exists and turns it into polished presentations, documents, websites and more, and it does so in minutes.